**Q: Restarted free ngrok, got a new URL. What do I change for my Zoom App?**

Four settings in Zoom Marketplace. ngrok is the HTTPS tunnel to your local server, and its free-tier URLs change on every restart. The Debugging Guide in the Zoom plugin for Claude (`zoom-apps-sdk` skill, in Anthropic's knowledge-work-plugins repository) says you must update all four each time:

1. Home URL: `https://xxxxx.ngrok.io`
2. Redirect URL: `https://xxxxx.ngrok.io/auth`
3. OAuth Allow List: `https://xxxxx.ngrok.io`
4. Domain Allow List: `xxxxx.ngrok.io`

The formats differ. The Redirect URL carries the `/auth` path, and the Domain Allow List entry is the bare host with no protocol. Replace `xxxxx` with the subdomain that ngrok just assigned.